A team that maintains request hooks in both Ruby and TypeScript will find one part of the Anthropic SDK syntax that matches and one part that does not. Handing the request to the next handler looks different: Ruby invokes `call_next.call(request)`, whereas TypeScript invokes `next(request)`. Attaching several of these middleware to a client looks the same. Both languages take them at client creation as an array under one option, written `middleware: [first, second]`.